# Design note: list views and detail views over beta resources

An internal dashboard built on the Anthropic Python SDK needs an index screen and a detail screen for four beta resources: deployment runs, vaults, memory stores and the memories inside a store. Each index calls a `list` method, which returns `SyncPageCursor[...]` wrapped around an item type.

| Resource | List call | GET path | Item type |
|---|---|---|---|
| Deployment runs | `client.beta.deployment_runs.list(**params)` | `/v1/deployment_runs` | `BetaManagedAgentsDeploymentRun` |
| Vaults | `client.beta.vaults.list(**params)` | `/v1/vaults` | `BetaManagedAgentsVault` |
| Memory stores | `client.beta.memory_stores.list(**params)` | `/v1/memory_stores` | `BetaManagedAgentsMemoryStore` |
| Memories | `client.beta.memory_stores.memories.list(memory_store_id, **params)` | `/v1/memory_stores/{memory_store_id}/memories` | `BetaManagedAgentsMemoryListItem` |

**Memories need two types.** The list yields `BetaManagedAgentsMemoryListItem`, whereas `memories.create(memory_store_id, **params)`, a POST to the same path, returns `BetaManagedAgentsMemory`. The memory index should therefore be annotated separately from the create form. It also requires a store ID, because memories are nested under stores.

**Vaults and memory stores can share one editor pattern.** Both provide `create(**params)` as a POST to the collection path, plus `retrieve` by GET and `update` by POST at the item path. For vaults the calls are `retrieve(vault_id)` and `update(vault_id, **params)` at `/v1/vaults/{vault_id}`, and all three methods return `BetaManagedAgentsVault`. For stores they are `retrieve(memory_store_id)` and `update(memory_store_id, **params)` at `/v1/memory_stores/{memory_store_id}`, and all three return `BetaManagedAgentsMemoryStore`.

**Deployment runs get no editor.** Besides `list`, that resource has one other method, `retrieve(deployment_run_id)`, a GET on `/v1/deployment_runs/{deployment_run_id}` that returns a `BetaManagedAgentsDeploymentRun` for the detail screen.